Imagine a research agent that reads public webpages and an operations agent that changes inventory records, both built with Claude Managed Agents (beta). The team wants access to the first to give no access to the second. On Claude Models on Google Cloud (Anthropic managed), giving each agent a workspace inside a single project fails that goal, because any IAM role granted in the project extends over both workspaces. The arrangement that works is one Google Cloud project for the low-trust agent and a different one for the high-trust agent.